Imagine a Gradle or Maven build that replaces the default Jackson version of the Anthropic Java SDK, which uses Jackson for JSON. If the SDK detects at runtime that the version is incompatible, it throws an exception. Suppressing that check is meant for developers who are sure the version really is compatible, and it leaves them with no guarantee that the SDK works correctly. Both `AnthropicOkHttpClient` and `AnthropicOkHttpClientAsync` offer the way to do it, named `checkJacksonVersionCompatibility`.